A Delegation decision about AI in creative work commonly ends in one of five outcomes. The result may be No AI, or AI may take the role of Consultant, Tool Builder, Co-Creator or Medium. Creative practitioners who want names for these results can find all five in the Claude Academy course "AI Fluency for Creative Work", where the seventh lesson, titled "AI roles as Delegation outcomes", sets them out.